A domain block in Claude Tag (Claude in Slack), in an Anthropic-hosted environment, applies when Claude runs a command such as `curl` in the sandbox and that command sends a request through Agent Proxy. It covers those requests in the channels the bundle applies to, while Claude works under its own identity. A block doesn't cover every request; web search, for example, isn't governed by blocks. For stronger control over a host, also leave it out of the environment's network access setting.